**Turning on the built-in Microsoft 365 server from JSON or a plist**

Administrators who write Claude Desktop on 3P configuration by hand, as JSON or a plist, enable on-device Microsoft 365 access with four required fields: a display name, the server type, the directory's tenant ID, and the client ID of the dedicated local-mode Entra app.

```json
{"name": "Microsoft 365", "server": "microsoft365", "tenantId": "DIRECTORY_TENANT_ID", "clientId": "APPLICATION_CLIENT_ID_FROM_STEP_1"}
```

The value `microsoft365` in `server` selects the local Microsoft 365 connector, and the object goes into `managedMcpServers`.